**Porting guide: moving a file-download step between Claude SDKs**

A prototype written in Python often ends by fetching a file that Claude's code execution tool created, such as a chart or a report. Those files live in the Files API. When the prototype is rewritten in another language, the download call changes its spelling, and the differences follow a few patterns.

Coming from Python's `client.files.download()`:

- **To TypeScript or Ruby:** keep the name. Both SDKs use `client.files.download()`.
- **To C# or Go:** capitalize both parts, giving `client.Files.Download()`.
- **To Java or Rust:** `files` becomes a method call, giving `client.files().download()`.
- **To PHP:** use arrows and the variable sigil, giving `$client->files->download()`.
- **To a shell script:** run the CLI command `ant files download`.

A language without an SDK can use the HTTP endpoint that retrieves the file's content directly:

```
GET /v1/files/{file_id}/content
```

Here `file_id` is the identifier of the created file.

A rewrite does not have to race a deadline to collect files that the prototype already produced. The code execution tool's container data is retained for up to 30 days, but files it creates in the Files API are outside that limit and persist until you delete them. A Go service deployed two months after the Python prototype ran can still fetch those files with `client.Files.Download()`, provided nobody deleted them.

The same rule means that old outputs accumulate. If the prototype had a cleanup step that deleted files after downloading them, carry that step over to the new language too.